**Claude Security GitHub Action: supported environments**

The Claude Security GitHub Action, which runs the Claude Security plugin for Claude Code in CI, works only on GitHub-hosted Linux runners on GitHub.com. GHE.com (data residency) and GitHub Enterprise Server are not supported. Scanning in a merge queue or on push events is not supported either, and by default a pull request from a fork fails the job. The sample workflow sets the runner as follows:

```yaml
runs-on: ubuntu-24.04 # Keep this: only GitHub-hosted Linux runners work.
```